**Decision guide: adopting Claude Cowork in an organization**

Claude Cowork is Anthropic's product for tasks that Claude carries out in a user's files and tools. Four questions shape how an organization takes it up.

**Is Cowork separate for us, or part of Claude?**
Cowork is now part of Claude. Users ask for what they need, and if the job involves their files, Claude draws on Cowork's capabilities automatically. Some organizations still have it separately, so check which case applies.

**Should we use a Claude account or our cloud provider?**
Either is possible. A customer that prefers its own cloud provider can access Claude through Microsoft Foundry, Amazon Bedrock or Gemini Enterprise Agent Platform.

**Do different groups need different limits?**
If so, use the admin controls for Teams and Enterprise. Access is set by team, tool permissions are controlled by department, and admins manage spend limits. Organizations that run a SIEM (a security information and event management system) can receive Cowork activity there, streamed through OpenTelemetry.

**Does a team need Claude to arrive as a specialist?**
Plugins address that need. A plugin packages tools, knowledge and workflows into a single install, which Anthropic says lets Claude show up "as a specialist from day one." Plugins comprise skills, which hold domain knowledge and best practices; tools, which connect Claude to what the team already uses; and sub-agents, specialized agents that handle specific tasks end-to-end.